A developer building a contract-summary tool is looking for some uploaded documents in the Claude Console and sees only material from the team's test environment. He belongs to both the test and the production environment, and he has been hunting through settings for a way to change which one he is viewing.

His team set those environments up as workspaces, the divisions of a Claude Platform organization that separate projects, environments or teams. The control for moving between them is the workspace picker in the Console sidebar.

To reach it, he opens a page that belongs to a workspace. The Files page at `platform.claude.com/files` is one example. With that page open, he uses the workspace picker in the sidebar to change from the test workspace to the production one.